**The `content_block_delta` event for text**

A `content_block_delta` event carrying text in a Claude API stream has two required fields, `index` and `delta`, according to a reference answer in the evaluation set of the Claude Cookbook guide "Retrieval augmented generation" (July 2, 2024). The fields `type` and `text` sit one level down, nested inside `delta`. Treating `type` and `text` as the two required top-level fields is a mistake, since it misses `index` and misplaces the nested values.